A flower wholesale marketplace has two builds under way. One is a chat feature for florists, written against the Messages API. The other is a restocking agent that runs on Claude Managed Agents. Both need stem prices from a Model Context Protocol (MCP) server that the marketplace already hosts at a public address, and the lead developer wonders what extra networking Claude requires to get there.

Because the pricing server is reachable from the internet, each build connects to it directly. The chat feature uses the Messages API MCP connector, and the restocking agent uses the Claude Managed Agents MCP connector. An MCP tunnel, which is in research preview on Claude Platform, is meant for a different case: a private MCP server that can't have a public endpoint, or a network that can't allow inbound traffic from Anthropic's IP addresses. Neither condition applies to this server.